No replay is a property of the Claude Managed Agents (beta) event stream, the Server-Sent Events (SSE) feed at `GET /v1/sessions/{id}/events/stream`. Each connection carries only what the session emits while that connection is open. If it breaks, through an httpx read timeout or a network blip, the replacement connection starts at the moment it opens. Events from the interval between the drop and the reconnect never appear on the new stream. A client that needs them reads the session's history from `GET /v1/sessions/{id}/events`.